**Long sessions in Build with Claude**

Build with Claude, the Claude Academy collection on Claude Code, the Claude API, and agents, teaches how to run long, hands-off sessions that can be trusted. Hands-off here means the session carries on without the person steering it throughout. This topic sits alongside others in the collection, such as Claude Code's core workflows and splitting big tasks across parallel subagents.